**`client.beta.files` and `client.beta.skills` in the Anthropic TypeScript SDK**

`client.beta.files` and `client.beta.skills` are the beta Files and Skills namespaces of the Anthropic TypeScript SDK. In version 0.122.0 (2026-08-27) they stopped sending the dated beta headers `files-api-2025-04-14` and `skills-2025-10-02`. From that release they returned the same shapes as the generally available `client.files` and `client.skills`, with type names that start with `Beta`. The change did not reach raw HTTP callers: a request that still sent one of those two headers kept receiving the beta shapes.